The `oss-review` skill in Anthropic's ip-legal plugin, part of the claude-for-legal repository, makes a copyleft dependency's severity rating depend on how it is linked. Static-linked LGPL in a proprietary product is rated Critical, and dynamic-linked LGPL is rated Low: "Same license, opposite rating." The skill warns that writing "LGPL — weak copyleft, linking rules vary" without doing the linking analysis is the answer that gets an engineer sued.